Work for a self-hosted Claude Managed Agents environment (beta) waits in a queue until a worker claims it. To claim those work items and run each session inside the worker's own process, start the polling command of the `ant` CLI:

```bash
ant beta:worker poll \
  --environment-id "$ANTHROPIC_ENVIRONMENT_ID" \
  --environment-key "$ANTHROPIC_ENVIRONMENT_KEY"
```

If your own script should deal with each claimed item, pass that script to `ant beta:worker poll` through `--on-work`. The poller then calls the script per work item in place of in-process execution.